**SEP-3415: Events Extension**

SEP-3415 is a Model Context Protocol (MCP) proposal on the Extensions Track, created on 2026-10-05, with Final status. It defines Events, an extension through which an MCP client subscribes to things that happen in an upstream system. A Slack message, a GitHub push and a PagerDuty incident are typical examples. When such an event occurs, an agent can react to it even though the user is not present. The extension applies to MCP protocol revision `2026-07-28` and later.